No local install is required to give a Claude agent memory that persists between sessions, if the memory comes from Mem0. The integration is hosted in the cloud rather than installed on the user's computer. Mem0 is listed on the Claude marketplace, where it carries the tagline "Persistent memory for AI agents & assistants".